**Q: What does a plugin's folder look like once its hooks have been migrated to prompts? Where do the shell scripts end up?**

The complete example in the plugin-dev toolkit's hook migration guide uses a sample Claude Code plugin named `my-plugin`. Originally, `validate-bash.sh`, `validate-write.sh` and `check-tests.sh` sit directly in `scripts/`. After migration, `hooks/hooks.json` uses prompt hooks, in which an LLM evaluates written criteria in place of a script, and the three scripts move into `scripts/archive/`. Deleting them is the stated alternative.

```
my-plugin/
├── .claude-plugin/plugin.json
├── hooks/hooks.json      # Now uses prompt hooks
└── scripts/              # Archive or delete
    └── archive/
        ├── validate-bash.sh
        ├── validate-write.sh
        └── check-tests.sh
```